**Re-enabling a capability after a Claude Team to Enterprise migration**

Re-enabling a default-off capability on a Claude Enterprise plan restores access to the content that already existed, because the underlying data is preserved even while the capability is turned off. Skills are one example. If the Team plan had skills enabled and members created custom skills, the migration does not delete them; they stay in the organization. As soon as an admin turns skills back on, those custom skills are available again. Other default-off capabilities work the same way.